A startup's only machine learning engineer has a test suite that scores his product's language model outputs. His finance lead asks whether they are overpaying, and his designer complains about slow responses. He needs evidence on both points.

"Picking the Right Model", a Code with Claude workshop in the `rightmodel/` folder of the anthropics/cwc-workshops repository, covers this problem. It uses a Claude Code skill for two jobs. The skill audits an LLM eval suite, meaning the set of tests that measure output quality. It also sweeps that suite across models and inference parameters, namely extended thinking and effort.

The goal of the sweep is to find the best quality-per-dollar and quality-per-second configuration. The first measure answers the finance lead's question about cost, and the second answers the designer's question about speed.